`Text` and `Box`, two elements available to mods (extensions that hook into Claude Code), were extended in Claude Code 2.1.299. A mod's `Text` gained four additions: `size`, `weight`, `mono` and `tabular`. A mod's `Box` gained named spacing steps that run from `xs` to `xl`. The same release deprecated `bold`, and `weight` is its replacement.